An amateur football league's scorekeeping app turns texted match reports into result rows. Each request insists that the model call the result-saving tool, and the app counts tokens first to estimate cost. After a switch to Claude Opus 5.6, both the real request and the token count fail.

Claude Opus 5.6 doesn't support forced tool use. In the Messages API, a `tool_choice` of type `any` or `tool` returns a 400 error, and the token counting endpoint rejects it the same way. The field is named `toolChoice` in the Java and PHP SDKs and `ToolChoice` in the C# and Go SDKs.

Set the type to `auto`, pair it with strict tool use or structured outputs, and state in the prompt when the tool applies, for example whenever a report contains a final score. The model might still skip the tool, so handle a response with no `tool_use` block.